# Decision guide: where does new material go in a custom Claude skill?

A custom skill is a directory built around a `skill.md` file, whose instructions Claude follows for a specific workflow. Skills need code execution enabled in Claude. They are also available in beta for Claude Code users and for all API users using the code execution tool. When a skill needs to grow, the kind of material decides its place.

**It is more text than fits in one file, or applies only to certain scenarios.** Add a file to the skill directory, for example `REFERENCE.md`, and refer to it in `skill.md`. The reference helps Claude judge whether it needs that resource during a run.

**It is work that Claude should do by running code.** Attach executable code files to `skill.md`. This is the advanced option, and scripts should be added with caution. Anthropic's own document skills show the range: Python (pandas, numpy, matplotlib), JavaScript/Node.js, packages that help with file editing, and visualization tools.

**It depends on a software package.** Ask where the skill will run.

| Environment | Package installation |
|---|---|
| Claude and Claude Code | Can install from standard repositories (Python PyPI, JavaScript npm) when loading skills |
| API Skills | Cannot install additional packages at runtime; all dependencies must be pre-installed in the container |

**It is really a different workflow.** Create a separate skill. An expense-report skill that starts collecting rules for meeting notes has become two skills, and several focused skills compose better than a single large one.